**Keeping auto mode in unattended Claude Code sessions after 2.1.302**

A script that runs `claude -p`, or an Agent SDK session, may name no permission mode at all. As of Claude Code 2.1.302, dated October 16, 2026, such a session started in `default` mode under any of three conditions: a third-party provider, telemetry turned off, or a fresh install. To stay in auto mode under those conditions, supply the flag `--permission-mode auto`.